**Getting `AADSTS65001` after adding a scope to the local Microsoft 365 connector in Claude Desktop. I assumed an unapproved scope would just be skipped?**

It isn't skipped for these scopes. Microsoft Entra refuses the whole token request with `AADSTS65001` while the connector requests any of the following without admin consent:

- `ChannelMessage.Read.All`
- `OnlineMeetingTranscript.Read.All`
- `User.Read.All`
- A OneNote scope (`Notes.Read`, `Notes.Read.All`, `Notes.ReadWrite`, `Notes.ReadWrite.All`)

The order matters: grant admin consent in Microsoft Entra first, and list the scope in the `scope` field of the connector's `managedMcpServers` entry afterward. For example, if you want meeting transcripts, have a tenant administrator consent to `OnlineMeetingTranscript.Read.All` before you put it in `scope`. In your case, check whether the scope that you just added has consent yet.